**What should I take care of when shutting down a session in a Zoom Contact Center integration, and is there anything to do before moving to a newer SDK?**

The Contact Center Web preflight runbook in the partner-built Zoom plugin, found in Anthropic's knowledge-work-plugins repository, groups these under cleanup and upgrade posture and lists three items. For cleanup, end the channel session and release service resources cleanly. If the integration is on iOS, forward the app lifecycle callbacks. Before upgrading, re-check the release notes for methods that have been renamed or deprecated. The runbook separately warns that SDK and API names can drift by version.